Venue lookups for a conference-planning service almost always come back correct from Claude Fable 5, yet they cost more than such routine browsing seems to deserve. An orchestrator setup may fit: one model directs the job and delegates work to another. Anthropic measured a Claude Fable 5 orchestrator with one Claude Sonnet 5 worker on 10 selected BrowseComp web-browsing problems that Claude Fable 5 reliably solved alone. Delegation averaged $6.45 USD per run against $11.99 USD, about half. At the 90th percentile it cost $12 USD against $33 USD, about a third. Two cautions apply: the delegated figures carry a measurement band of about 20%, and they come from the same runs used to select the problems. The service should trial the pairing on its routine lookups and track both the average and the 90th percentile.